**Q: I just finished my first run of the Claude for Healthcare fraud-detection skill. Where did the results go, and what should I open?**

Each run writes its own timestamped directory:

```
~/.claude/data/healthcare/fraud-detection/out/run-<timestamp>/
```

Open `index.html` there. It is a sortable, ranked dashboard of every flagged provider, showing exposure dollars, scheme mix, finding count and top adjudication outcomes, with links into the per-provider referral packets.

The same directory holds the stage snapshots, `referrals.json`, `adjudicated.json` and `synthesized.json`. Together they form a full audit trail across the skill's three stages: Detect, Adjudicate and Synthesize.